**What new features came with the Claude Sheets GA announcement? Short list, please.**

Anthropic's announcement that Claude Sheets was generally available named four features users could now also use. Connected sheets fill a tab from a connector and refresh it with a click. Dynamic sheets let you test scenarios in a model with sliders and trace any number back to its formula. Custom visuals put a chart you describe right on the grid. Walkthroughs give you a step-by-step tour of a large sheet from Claude. Separately from those four, the same announcement mentioned pivot tables, filter views, more functions and room for larger sheets.